**Q: Our config file lets each team choose its own Claude `thinking.type`. Which choices will blow up once I roll out `block_binding` to everyone?**

Acceptance of `block_binding`, the beta object that sets how mismatched thinking blocks are handled, depends on the thinking type in the same request. On a model that runs the preserved-thinking check, pair it with `adaptive`. These combinations fail:

| `thinking.type` | Result |
|---|---|
| `"disabled"` | 400 on every model when `block_binding` is sent |
| `enabled` | 400 on Claude Fable 5.2 |
| `"between_tools"` | Claude Sonnet 5.5 rejects `block_binding` |

Teams that keep thinking disabled must omit the object. Every request that does carry it also needs the header `anthropic-beta: thinking-binding-controls-2026-08-01`.